An equipment-rental firm keeps separate claude.ai organizations for its crane division and its generator division. A developer adds a connector for the fleet-availability server in the generator organization, and it fails, although the pods in the cluster are connected.

Two conditions on the claude.ai side of a Claude Enterprise MCP tunnel are next to verify.

First, the tunnel has to be in the connector's organization. The generator organization must list it under **Tunnels**, which an Owner or Primary Owner reaches from **Organization settings > Tunnels**.

Second, the tunnel needs a certificate. While the tunnel's page shows **Needs certificate**, Claude sends the tunnel no requests, so a connected tunnel client has nothing to pass along to the MCP server.

If both conditions hold, the check moves on to the connector URL: its subdomain must match a route in each install, and it must include the MCP server's path.